With customer-owned storage, available through Enterprise Frontier Safeguards, Anthropic's systems still access the organization's bucket. They write the organization's Sealed Safety Data to it and read that data back in order to run automated safety monitoring, the fully automated check of prompts and responses for misuse. For an Amazon S3 bucket, Anthropic documents its calls in terms of AWS CloudTrail.